**`--server-card` and `server-card/check`**

`--server-card <url>` lets the MCP Inspector CLI client reach a Model Context Protocol server through the Server Card that the server publishes, filling in the URL and headers from the card. `server-card/check` is a separate `--method` value that examines how a Server Card is hosted, without connecting. Its target can be a card URL, an AI Catalog URL, or a domain.

```bash
mcp-inspector --cli --server-card <url> --method tools/list
```